An OIDC JWT is the credential that the setup component of an MCP tunnel stack on Claude Platform (research preview) exchanges, through your federation rule, to authenticate to the Tunnels API. The component is a Job under Helm and the `setup` service under Compose. A failed exchange has the failure modes known from Workload Identity Federation: subject, audience, issuer, JWKS and lifetime.